A crossword-puzzle publisher has Claude return clues as JSON with a fixed shape. While writing the system overview, the developer reaches a blank row: after a call finishes, what remains on the platform's side, and for how long?

The publisher is using structured outputs, the Claude feature that makes responses follow a JSON schema. Its prompts are not stored, and neither are Claude's outputs. The single item retained is the JSON schema, which is cached for up to 24 hours. That period counts from the schema's last use.

In terms of zero data retention (ZDR), the feature's eligibility is qualified. The developer's row should carry one more note: restrictions apply to Covered Models. For the crossword service, the clue schema is the cached piece, while the puzzle themes sent in and the clues sent back are not kept.